**Q: When prompt edits don't move a feature's score, the answer is more instructions and examples, isn't it? That has been my approach with our Claude app for three rounds.**

Three rounds without movement is the signal to stop adding content. In eval hill-climbing (change the app, rerun the same eval, repeat), writing more for a feature that hasn't moved in three rounds is a mistake until you have asked where the failure comes from. It may belong to the grader that scores the outputs, it may belong to the harness that runs the cases, or it may be structural. Check those three possibilities first, and only then decide whether further content for that feature deserves another round.